A solo developer named Tomás runs a recipe app whose long cooking guidelines go to Claude as a plain string in `system`. He wants to mark exactly where the unchanging part of his request ends, so that it is not reprocessed at full input price each time.

Prompt caching on the Claude API handles this with an explicit breakpoint, a marker placed after the static prefix. To set one on the system prompt in Anthropic's Python SDK, pass `system` as a list of text blocks and add `cache_control` to the block:

```python
client.messages.create(
    model=MODEL,
    max_tokens=512,
    system=[{"type": "text", "text": STABLE_PREFIX, "cache_control": {"type": "ephemeral"}}],
    messages=messages,
)
```

Here `STABLE_PREFIX` holds his guidelines and `MODEL` his model string. The text must stay identical byte for byte between calls, because any change above the breakpoint triggers a new cache write.